**Telling which permission mode is active**

A gray `⏸ manual mode on` in the Claude Code CLI means the session is in `default`, also known as Manual mode. The other label beginning with `⏸` is `⏸ plan mode on`. Four labels begin with `⏵⏵`: `⏵⏵ auto mode on`, `⏵⏵ accept edits on`, `⏵⏵ bypass permissions on` and `⏵⏵ don't ask on`. Whichever mode is active, its label appears in the status bar.